**Matching a repository action to the right GitHub trigger**

When the goal is to run Claude Code in the cloud after someone creates, publishes, edits, or deletes a release, the category to choose is Release. Opening, editing, closing, reopening, labeling, assigning, or otherwise updating an issue belongs to the Issue category. A PR being opened, closed, assigned, labeled, synchronized, or changed in some other way falls under Pull request. These are the three categories of the GitHub trigger on a Claude Code cloud scheduled task, formerly a routine, a feature whose behavior may change during its research preview.